**Is Anthropic's access-to-justice work with Claude a brand-new effort, or did something come before it?**

It builds on an earlier program. On October 28, 2026, Anthropic said it was funding public interest groups that build artifacts (interactive tools in Claude) for access-to-justice work, along with legal education programs teaching future lawyers to build with Claude. Anthropic said the access-to-justice work builds on the Oxford Justice Innovators Programme. That is Anthropic's 12-month program with the Oxford Institute of Technology and Justice and Microsoft, and it supports up to 10 innovators expanding access to justice.